Diego's team writes everything in React, and he has been asked to add video calls to a real-estate agency's viewing site. He wonders whether he must write all the state handling and player elements himself. The Zoom plugin's video-sdk/web skill sends React developers to `@zoom/videosdk-react`, the official library for the Zoom Video SDK.

It provides four hooks:

- `useSession`
- `useSessionUsers`
- `useVideoState`
- `useAudioState`

Two pre-built components come with it as well, `VideoPlayerComponent` and `ScreenSharePlayerComponent`. Diego can start from the skill's `examples/react-hooks.md` guide, which covers the library. The skill also lists an official sample repository for the React SDK, videosdk-react, at https://github.com/zoom/videosdk-react.